**Three of our ten workspaces on Claude Platform on AWS should be able to encrypt and decrypt with our KMS key. Where do I name those three?**

Name them by compartment ID in the `StringEquals` condition of the customer-managed encryption key (CMEK) policy. In the sample policy it sits in the `AllowClaudePlatformOnAWSCrypto` statement:

```json
"StringEquals": {
  "kms:EncryptionContext:anthropic:compartment_uuid": ["<COMPARTMENT_UUID>"]
}
```

The value is an array, so give it one compartment ID for each of the three workspaces. If the key is already attached to any workspace, that workspace's ID must be in the array too.

Should you later want all ten covered, delete this `StringEquals` entry and leave the `ArnLike` entry on `aws:SourceArn` in place. Every workspace in the AWS account can then use the key.